**Bootcamp grad, never touched an LLM API. In what order should I set things up for Claude?**

There are three opening steps, laid out at platform.claude.com/docs/en/home:

1. Choose a model.
2. Pick how you want to build.
3. Install an SDK, the client library you use to call Claude from code.

For step one, if you're unsure, Anthropic suggests starting with Claude Opus 5.6 (API ID `claude-opus-5-6`) for most workloads. Organizations that use zero data retention should check the data retention requirements before choosing it.

With those done, open the Quickstart at platform.claude.com/docs/en/get-started. It teaches you to make your first API call in minutes.